The old and new versions of a library's overdue-notice generator disagreed in three places: a value that changes on every run, the wording of an error message, and one fine amount. The systems librarian wanted to know which of these could be ignored.

The Code Modernization plugin's `/code-modernization:modernize-verify` command gives Claude narrow rules. A mask hides part of an output from the comparison, and Claude masks only what legitimately varies and says why; one regex beats a list of byte ranges. Text that a runtime generates, such as an exception message, is not product output, so Claude prints only its class or masks it.

Any other difference is a finding. The fine amount gets reported, and Claude never hand-edits an output to make the two sides match.